The only computer in a bicycle-courier dispatch office is a Windows desktop, and its part-time developer has to manage the company's Claude Console organization from it. The `ant` CLI's curl installer covers macOS, Linux and Windows Subsystem for Linux (WSL), so on Windows she can install it inside WSL. From a WSL shell she runs:

```bash
curl -fsSL https://platform.claude.com/install/ant.sh | sh
```

With the admin role, she can then sign in there using `ant auth login --profile admin --admin`, which adds the organization-wide `org:admin` scope to her sign-in.

One habit has to change. She normally launches her scripts from the Windows side, but after signing in with the CLI inside WSL she should run her code in WSL too, so that it finds the sign-in.